Lucas freelances on a Max plan and has just joined a client's Team organization for a contract. He likes having Claude Code publish his pull request walkthroughs as web pages, and he wants to know who controls that feature on each account.

These pages are Claude Code artifacts, live pages hosted at a URL on claude.ai. They are available on Pro, Max, Ultra, Team, and Enterprise plans, and control differs by plan. On Pro, Max, and Ultra, an artifact is private to you until you share it, and no admin management applies. On Team and Enterprise, artifacts are on by default, and an Owner can turn them off for the whole organization in claude.ai admin settings.

If Lucas can publish on his Max account but not on the client's, an Owner having switched artifacts off is one possible cause. The plan is only one of several requirements.